**I updated our agent's system prompt on the Claude Platform, but Claude in Slack acts exactly as before. How long until it syncs?**

It won't sync, because you changed a different product. The agent you edited belongs to Claude Managed Agents, the developer product configured through the Managed Agents API. Claude in Slack is Claude Tag, and the two have no settings in common.

The separation runs both ways: an agent defined on the Claude Platform has no effect on Claude's behavior in Slack, and nothing in Claude Tag admin settings configures a Managed Agent. To change Slack behavior, have an admin use `claude.ai/admin-settings/claude-tag`, or edit **Channel instructions** on the channel's Configure page if editing isn't restricted to admins.